**Upgrading an existing Claude Team organization to Enterprise**

The same-organization upgrade is the path Anthropic recommends when a Claude Team plan moves to an Enterprise plan. The existing Team organization is kept and changed to Enterprise by following the upgrade path. All chat history and conversations are retained, along with projects and shared content, user memberships and roles, and some of the Team organization's settings. The alternative is to create a brand new Enterprise organization, in which case everything has to be set up from scratch.